`verify` in the Claude Rust SDK has a fixed direction: raw request data goes in and a parsed event comes out. For a Managed Agents (beta) webhook, the `body` passed to `client.beta().webhooks().verify(&body, &headers)?` has to be the request body as it was received. A parsed event is the method's result, so it does not belong among the arguments.

```rust
// in: raw body and headers    out: parsed event
let event = client.beta().webhooks().verify(&body, &headers)?;
```